Gabriel writes onboarding scripts for a small agency and wants the shortest setup that puts the agency's gateway model in Claude Code's menu. He wonders whether leaving out the label and the blurb will break anything.

It won't. Only the ID is needed to add the custom entry to the `/model` picker:

```bash
export ANTHROPIC_CUSTOM_MODEL_OPTION="my-gateway/claude-opus-5-5"
```

Both `ANTHROPIC_CUSTOM_MODEL_OPTION_NAME` and `ANTHROPIC_CUSTOM_MODEL_OPTION_DESCRIPTION` can be skipped, and each has a fallback. With no name set, the row displays the model's name when Claude Code recognizes the ID; for an unrecognized ID, it displays the ID itself. With no description set, Claude Code uses `Custom model (<model-id>)`. Gabriel can add either variable later if he wants friendlier wording.